Claude enterprise search, the "Ask Your Org" project on Team and Enterprise plans, is particularly valuable in five areas. Executive briefings cover prompts like "What happened yesterday while I was out?" Project research includes "What are the current blockers on the Infrastructure project?" Policy and process questions include "What is our vacation policy?" Onboarding covers questions such as "How does our authentication system work?" Performance reviews can use requests like "Summarize team contributions to the Platform initiative".